**Limiting SSO sign-in to active SCIM directory members**

An identity provider connection can accept sign-ins only from people marked active in its SCIM directory. Primary owners and parent organization owners fall outside that restriction. To check whether a particular connection applies it, request the effective organization settings from the Compliance API (GET `/v1/compliance/organizations/{organization_id}/settings`), find the connection in the `identity_providers` setting, and read `sso_restricted_to_scim_directory_members`. A true value means the directory-based limit is in force for that connection.